A disclaimer footer on a social studies plan from the `k12-lesson-plan-creation` skill marks the case where the Learning Commons Knowledge Graph was not connected and Claude was told to work from best knowledge. The other path applies when that standards connector is available: following "Step 2 — Ground in standards" in SKILL.md, the skill in anthropics/k12-teacher-skills points Claude to the Social Studies part of `references/learning-commons-kg.md`.